**Q: I've run Docker for years and always detach background containers. Can I change `on-work.sh` in the MongoDB cookbook's sandbox to `docker run -d`?**

That change would break it. In the self-hosted sandbox of the MongoDB Atlas cookbook for Claude Managed Agents, `on-work.sh` is the `--on-work` script that the poller calls for each work item, and it has to block until its container exits. The reason is that `ant beta:worker poll` posts a stop on the work item as soon as the script returns, and the CLI offers no way to opt out. With a detached `docker run -d`, the poller could stop the work before the container had claimed it, and the agent's `bash` tool call would never run.